Automation engineer Joaquín uses Claude Code in a Code Mode session with auto mode on. Claude's code makes tool calls, and he wants one particular call stopped. He described it in a plain-language rule for auto mode's classifier and expected each call to be checked against that rule as it happened.

The check works at a different level. In a Code Mode session, the classifier applies `hard_deny` (actions blocked even when the user asks) and `soft_deny` (destructive actions that user intent can clear) to each piece of code as a whole, before the code runs.

To block a specific tool call that the code makes, Joaquín needs a `permissions.deny` rule. Those rules are hard blocks based on tool patterns, unlike the prose entries in `autoMode.hard_deny` and `autoMode.soft_deny`.